`INC-2018.md` is a fictional incident thread in the anthropics/oncall-kit GitHub repository, stored under `test-fixtures/corpus/threads/` with other test fixtures. Its heading reads "INC-2018 — 2026-06-09 (FICTIONAL — test fixture)". The file imitates an incident channel conversation: an alerts bot reports `mq-depth` firing, and a responder named Priya Shah checks the `mq.depth` panel, greps `coordinator.log` for `lease\|lock`, and looks for a deploy that touched the coordinator. She gives the root cause as "slow drain overnight; capacity dip", records the fix as "noted; auto-recovered", and marks the incident resolved once metrics are back to baseline.